**`commands/run-checks.md` (Environment-Aware Command example)**

`commands/run-checks.md` is the "Environment-Aware Command" example in the command-development skill of the plugin-dev plugin (anthropics/claude-plugins-official). This Claude Code plugin command adapts its behavior to the environment passed as `$1`, its first argument. It loads that environment's checks file from the plugin path `${CLAUDE_PLUGIN_ROOT}` and uses inline bash to print `FULL` for `prod` and `BASIC` for anything else.

```markdown
---
description: Run environment-appropriate checks
argument-hint: [environment]
allowed-tools: Bash(*), Read
---

Environment: $1

Load environment configuration: @${CLAUDE_PLUGIN_ROOT}/config/$1-checks.json

Determine check level: !`echo "$1" | grep -E "^prod$" && echo "FULL" || echo "BASIC"`
```